**Why would Anthropic deprecate a request parameter at all?**

*And once it does, who enforces it, the model or the API?*

Anthropic occasionally deprecates a Claude API request parameter when it no longer applies to current models. Either side can then enforce it, with different reach. A new model can reject the deprecated parameter in requests sent to it. A new API version can go further and remove the parameter for every model.

`temperature`, `top_p` and `top_k` show both routes. On API versions before `2026-10-21`, Claude 4.7 and later models and Claude Mythos Preview return a 400 error when one of them has a non-default value. API version `2026-10-21` then removed all three. For these parameters, the recommended fix is to omit them and use prompting.